**Test plan: an invoice-form reader on Claude, deployed to three platforms**

*System under test.* A service sends scanned invoice forms to Claude through the Messages API and collects the field values. Pulling content out of forms is a typical vision task, alongside interpreting charts, and the multimodal cookbook recipe at https://platform.claude.com/cookbook/multimodal-getting-started-with-vision gives techniques for both. The team reads it before writing prompts.

*Targets.* Claude Platform on AWS, Amazon Bedrock, and Microsoft Foundry.

**Suite A: Claude Platform on AWS.** This platform shares its vision availability table with the Claude API: all models, Messages API and Claude Managed Agents, no footnoted restrictions. The team reuses its Claude API image tests here.

**Suite B: Amazon Bedrock.** Being on AWS does not let Bedrock reuse Suite A, because Bedrock limits image sources to base64. The cases are:

- Every outgoing image is embedded as base64 data, and none is referenced by URL or by a Files API `file_id`.
- A scan whose base64-encoded form exceeds 5 MB is caught by the service before sending. The fixture is sized by its encoded length, since that is what the per-image cap measures.
- A request with several scans, each under 5 MB encoded, is tested separately, because Bedrock also has a lower total request size.

Suite B would apply unchanged to Amazon Bedrock (bedrock-runtime), where Messages API image requests face the same three conditions.

**Suite C: Microsoft Foundry.** Vision is available for all models through the Messages API, and the Foundry entry has no note about source type or size. The Bedrock-specific assertions are therefore left out.

*Exit criterion.* A person compares extracted values against the original scans on each target.